While rebuilding a bakery's ordering website, freelance designer Mei-Ling works with Claude Code interactively, typing requests and reading the replies. When Claude Code starts another agent to handle a piece of the job, she wonders whether she has to sit and wait for it to finish before moving on to the checkout page.

By default, she can carry on. In interactive Claude Code sessions, an agent spawn, meaning an agent that gets started during the session, runs in the background by default, so the user can keep working while it goes. Two conditions limit this default. It is stated for interactive sessions, and it covers only agent spawns that aren't teammates. Since Mei-Ling's session is interactive, a spawned agent that isn't a teammate runs in the background while she turns to the checkout page.